**I ran the Claude Gateway Terraform example for Cloud Run with the defaults. Why can't I open the service from the internet?**

That is the intended behavior. The module in `examples/gateway/gcp/terraform` of the anthropics/claude-code repository deploys the Cloud Run service with no public URL by default. The setting responsible is ingress, which controls where traffic to the service may come from:

```hcl
ingress = "INGRESS_TRAFFIC_INTERNAL_ONLY"
```

With that value, you reach the gateway in one of two ways. You can connect from inside the VPC, or you can go through private-access networking that is set up separately, since the module does not provision it. A request from the open internet is not one of the available paths.